**Q: Writing error handling for the Claude Tag bundle repositories request. Which endpoint-specific errors exist, and can I tell them apart by status code?**

The status code alone will not separate them, because all four use HTTP 403. The beta Claude API endpoint Get Bundle Repositories (`GET /v1/organizations/claude_tag/bundles/{bundle_id}/repositories`) has these specific error codes:

- `api_key_scope_missing`
- `claude_tag_writes_not_enabled`
- `compliance_configuration_restricted`
- `organization_level_scoped_api_key_required`

To learn which one you received, look at `error.details.error_code` in the response body. Your handler should also be ready for the Claude API's general HTTP errors, which this endpoint can return in addition to the four codes.